**Finding unused skills and their context cost in Claude Code**

Pruning unneeded skills in Claude Code depends on two pieces of information. A user has to know which skills have loaded without being used, and what every skill costs in context. Claude Code supplies both through a single command, which lists the unused loaded skills alongside the per-skill context cost so that the unnecessary ones can be dropped. That command is `/skill-doctor`.